**Q: One of our engineers is in two directory groups that we mapped to different Claude roles. We use just-in-time login provisioning. Which role wins, and when do changes show up?**

The highest-permissioned role wins. With Just-in-time (JIT) provisioning plus group mappings, which tie Identity Provider (IdP) groups to roles in Claude or Claude Console, a user in at least one mapped group is provisioned at login with the highest-permissioned role among their group memberships. An engineer in one group mapped to Admin and another mapped to User would come in as Admin.

Later group changes reach Claude or Console at the person's next login, when their role and seat type update. If they lose group access, they can't log in, but they remain in the user list until a login attempt or manual removal.